**I usually double-quote secrets in `.env`. Same habit for the mail password on self-hosted Claude Managed Agents with Docker Compose?**

Use single quotes for this one. The line looks like this:

```text
CMA_MAIL__PASSWORD='your-password'
```

When the password itself contains a single quote, write that character as `\'`. A password of `night'owl` becomes:

```text
CMA_MAIL__PASSWORD='night\'owl'
```

Two kinds of password can't be used at all: one that ends in a backslash, and one with a backslash directly before a single quote. If yours has either, you need a different SMTP password. After editing `.env`, recreate the `cma-server` service, keeping in mind that a restart fails any check that is running.